Writing a key-rotation procedure for a translation agency, Mei lists a single action: paste in the new file. The agency's job-assignment agents run in a self-hosted Claude Managed Agents deployment, and a Keycloak realm holds the deployment's key set so it can accept the workload authorization grants the deployment signs. Her draft is missing two actions.

When a new key set arrives, the administrator acts at once:

1. Replace the set in the identity provider, where it was pasted into **Validating public key**.
2. Replace the set in the deployment's client, where it was imported on the **Keys** tab as a **JSON Web Key Set**.
3. Click **Save** on that client's **Settings** tab.

The third action is needed even though nothing on that tab was edited. Without it, a key that was removed from the set can keep working.